The formats guide of the Common Room plugin's compose-outreach skill ends with a list of what to avoid on every channel it covers (email, call scripts and LinkedIn messages). Outreach should not start with filler such as "I hope this email finds you well" or with defensive language such as "I know you're busy but...". It should also avoid multi-paragraph messages with multiple asks, vague subject lines like "Following up" or "Quick question", and fabricated familiarity such as "I've been following your company for a while...".